The GitHub prompting tutorial and the Google Sheets prompting tutorial were the two recommended ways to learn prompt engineering with Claude, according to a reference answer in the evaluation set of the Claude Cookbook's Retrieval Augmented Generation guide (July 2, 2024). In the recorded run, the pipeline's generated answer named both tutorials. It also called the GitHub one "example-filled" and the Google Sheets one a "lighter weight version", and the judge model, Claude 3.5 Sonnet, marked it correct.